**In Claude Managed Agents, is session history part of the sandbox? I figured everything about a session lived in its container.**

No, session history belongs to the service. Claude Managed Agents has two parts that a customer can host, and they do different jobs.

A sandbox is an isolated workspace, such as a container or a VM, in which an agent's tools run commands and work on files. The service is the API, the agent loop, and the storage that holds agents, sessions, and session history.

So a file that the agent edits with a tool is sandbox territory, while the session's stored history is kept by the service. Self-hosted sandboxes move only the sandboxes to you, and self-hosted Managed Agents moves both parts.